**Pairing session: cleaning up a staging shell for Anthropic federation**

Two engineers are preparing a staging job that uses the Anthropic SDK with Workload Identity Federation (WIF), which exchanges an identity provider's JWT for a short-lived Anthropic token. The job's script reads:

```bash
export ANTHROPIC_API_KEY=""
export ANTHROPIC_PROFILE=staging-profile
export ANTHROPIC_WORKSPACE_ID=wrkspc_...
```

**Mara:** I blanked the old key, so the profile should take over.

**Ilya:** Blank is risky. An empty variable can still hold its slot in the SDK's credential precedence chain, and that slot is second, above the profile. `ANTHROPIC_API_KEY` or `ANTHROPIC_AUTH_TOKEN` overrides federation completely, so a migration from keys has to remove them. Replace the first line with `unset ANTHROPIC_API_KEY ANTHROPIC_AUTH_TOKEN`.

**Mara:** Done. What does the second line load?

**Ilya:** A profile is a named configuration file, so the SDK opens `<config_dir>/configs/staging-profile.json`. It does that before considering the federation environment variables.

**Mara:** And if the file isn't on this machine, do the variables act as a backup?

**Ilya:** No. A named profile that is missing gives you an error, and the SDK tries nothing further. Don't confuse it with the active profile, which comes from `<config_dir>/active_config` or else a profile called `default`. That one is consulted last, after the federation variables.

**Mara:** The third line points the job at another workspace, at least.

**Ilya:** Only if the profile leaves `workspace_id` out. Once a profile is loaded, environment variables fill its gaps and never replace what it states explicitly. Open the file: if `workspace_id` is there, your export changes nothing, and the edit belongs in the profile.